Updating a Zoom user's settings requires the OAuth scope `user:write`, while viewing a profile needs `user:read` and full user access comes with `user:master`. When an app has to do these things for everyone in the account, the matching admin scopes are `user:write:admin`, `user:read:admin` and `user:master:admin`. The partner-built Zoom plugin for Claude, in the anthropics/knowledge-work-plugins repository, records these permissions in its scopes reference.